**Block order in a `user` message with async results**

Block order follows one rule in every `user` message on the Claude Messages API: `tool_result` blocks precede text. Late results from async tools, the `tool_result` blocks sent after a call was first answered with `status: "running"`, are no exception. If a message contains two late results and a sentence from the user, both results come first and the sentence comes last. Between the two results, either order is valid.